Having signed a spending commitment with Anthropic, a procurement manager wants to know whether a new tool can draw it down, and what else will show up on invoices. The tool is Tessera AI, which supports linked billing (beta) for customers whose Claude Platform organization Anthropic bills directly. Once that organization is linked in Tessera AI, Anthropic bills the Claude usage there, and the customer can cover it with an existing Anthropic commitment or pay as you go. Two limits matter for the manager's budget. Some credits can't be used. And any subscription that Tessera AI itself charges is billed separately, so it won't appear in the Anthropic bill for Claude usage and needs its own line.